The US-only inference setting applies to a Claude Enterprise organization, where it keeps model processing within the United States on usage-based plans. The Claude API is handled separately. Developers who want to know the inference location options for the Claude API, meaning the choices about where models process requests, will find them under data residency in the Claude API Docs.